The owner of a small catering business keeps the company's spending, earnings and tax matters in Melso. She also uses Claude, and she wants to know whether anything exists that lets her work with those company finances from Claude's side.

The Claude marketplace lists a plugin for this, named Melso, at https://claude.com/marketplace/plugins/melso. Its description reads: "Work with your company's expenses, income, taxes and Gestiones in Melso." The description names four areas, and three of them match what she tracks: expenses, income and taxes. The fourth is Gestiones, a name that the listing uses alongside the other three.

She also wants to know who is behind the plugin. The listing answers that in two parts. The plugin is made by Melso, the same name as the product where her records are kept, and the listing carries the label "Anthropic verified."